`permission_not_held` is the `error.details.error_code` value that the Claude Messages API (`POST /v1/messages`) returns with HTTP status 403 when an identity is missing a permission. The identity in question is the user or service account that the request acts for, and the missing permission is one that the request needs. An organization admin can resolve the error by giving that user or service account a role that includes the permission.